**ADMET Prediction in Conversation: The Inductive Bio Plugin**

Five processes are grouped under the abbreviation ADMET: absorption, distribution, metabolism, excretion, and toxicity. Inductive Bio builds models around these five. Its ADMET models predict the chemical and pharmacokinetic properties that determine whether a molecule can become a viable drug.

Inductive Bio appears as a plugin in the Claude marketplace, at claude.com/marketplace/plugins/inductive-bio. The listing carries an "Add to Claude" link and summarizes the plugin in one line: "State-of-the-art ADMET prediction models for drug discovery." That phrase is the listing's own description of the product.

The listing also makes a case for putting these predictions inside a conversation. It names three things that scientists can do when ADMET predictions are surfaced directly in the chat:

1. Evaluate compounds.
2. Triage ideas.
3. Prioritize which molecules to synthesize.

All three, according to the listing, can be done without the scientist leaving their existing workflow. The third task ties back to the purpose of the models. Because the predicted properties bear on whether a molecule can become a viable drug, a scientist can consult them when choosing which candidates to make.

**Review questions**

- What does each letter in ADMET stand for?
- What kinds of properties do Inductive Bio's models predict, and what do those properties determine?
- Which three activities does the Claude marketplace listing say in-conversation predictions support?